A quiz generator fills in question cards live as JSON streams to the browser. Its developer finds that a refusal arriving after the first cards ends the response, although a backup model is listed.

Server-side fallback on the Claude API (beta, header `server-side-fallback-2026-07-01`) retries refused requests on another model, but two cases on streams get no further attempt. They apply when the requested model or a fallback model is later than Claude 5.5, such as claude-sonnet-5-6:

- The request has a JSON output format, from structured outputs, and the stream has already delivered text.
- The refusal cuts off a strict tool call, one made under strict tool use.

The quiz generator hits the first case. It should treat the refusal as the end of that stream. Both cases are limited to streaming, so a non-streaming request avoids these two, though other schema limits still apply.